Anthropic's clinical-trial-protocol skill, part of the anthropics/healthcare repository, sets rules for missing covariates and dropouts in a trial's statistical plan. Missing covariates are handled by complete-case analysis if few are missing, or else by multiple imputation. For dropouts, the plan compares time to discontinuation using Kaplan-Meier methods and the log-rank test, tabulates the reasons, and assesses whether differential dropout suggests informative missingness. The reporting the skill asks for describes the missingness patterns, gives n (%) missing, and covers reasons by arm, sensitivity results and the impact on conclusions.